**Installed versus invoked**

A platform engineer built an add-on for her company's Claude Code and Cowork users and announced it on Monday. She has two questions about Tuesday: whether colleagues installed it, and whether they ran it.

Both are covered by Get Plugin Usage in the Claude API's organization Analytics API:

```
GET /v1/organizations/analytics/plugins
```

It returns per-plugin install and invocation usage for a given day, with pagination, so she reads through the pages to find her plugin. Install usage addresses her first question and invocation usage addresses her second. To split the numbers, `group_by[]` accepts `user_id`, `rbac_group_id` or `product`, and each row then covers one plugin paired with one user, group or product. On this endpoint the products are limited to `cowork`, `claude_code` and `chat_cowork_unified`.